**Keeping a RAG conversation going when retrieval comes back empty**

A knowledge base lookup sometimes finds no match or breaks down. In a Claude API application with a custom search tool, raising an error is not the recommended response. Telling Claude what happened lets a model such as `claude-opus-5-6` explain the empty outcome to the user and continue the exchange. The way to do that is to skip the usual `search_result` blocks for that call and put a short text block in the tool result:

```json
{"type": "text", "text": "No results found."}
```